Searching is covered by two tool names, `search_products` and `search_securities`, in a Claude connector made for financial advisors. Four other tools round out this group of six: `acknowledge_terms`, `build_comparison_link`, `get_advisor_center_link`, and `get_analysis_date`. Each one appears in the tool list of BlackRock Advisor Center, the connector that brings Advisor Center 360° insights and analytics into Claude.